**Q: If a company doesn't compete with us today, I figure the competitive-brief skill leaves it out. True?**

Not true. The competitive-brief skill in Anthropic's product-management plugin has a level for such companies, called adjacent competitors: products that do not compete today but could. It describes three kinds. One is companies whose technology, customer base or distribution resembles yours and who could expand into your space. Another is larger platforms that could add your functionality as a feature. The third is startups attacking a niche that could grow into your core market. Adjacent competitors are one of four levels in the skill's competitive set, alongside direct competitors, indirect competitors and substitute solutions.